A bakery owner's nephew wires order emails into a no-code automation tool with a generic HTTP step that calls the Claude API directly. He holds an OAuth token, not an API key, and pastes it into the header field that an API-key tutorial used. Every run ends in 401 `authentication_error`.

The token is in the wrong header. Sending an OAuth bearer token through `x-api-key` makes the Claude API reject the call:

```
x-api-key: <token>
```

For raw HTTP calls, an OAuth token belongs in `Authorization`, preceded by the word `Bearer`:

```
Authorization: Bearer <token>
```

In the automation tool, he deletes the `x-api-key` row and adds an `Authorization` row whose value is `Bearer`, a space, and the token. Rerunning the step without that edit is pointless, since a 401 is not a retryable error.